**How to Give Claude Browser Tasks With Microsoft's Playwright Plugin**

Microsoft's Playwright plugin, found in the Claude marketplace, is an MCP server (a provider of tools that Claude can use) for automating a browser and testing web workflows end to end. You operate it in natural language: describe the browser task, and Claude uses the appropriate automation tools to complete it.

**Open a page and capture it.** The marketplace listing suggests "Navigate to example.com and take a screenshot". This request draws on two key capabilities, URL navigation and screenshots.

**Enter data.** For forms, the listing's example is "Fill out the login form with username test@email.com". File uploads and browser dialogs are handled by the plugin as well.

**Act and wait for a result.** "Click the Submit button and wait for the confirmation message" pairs a click on an element with waiting for the page's response.

**Check a whole flow.** An end-to-end test verifies a complete workflow, as in "Run an end-to-end test that verifies the checkout flow works correctly". For this kind of work the server provides test assertion tools, along with tab management, network request inspection and console message retrieval.

**Go beyond the examples.** Generating PDFs and running custom Playwright scripts are also among the key capabilities, and they can be requested in the same plain way.

None of these prompts names a tool. Each one states the task, and the choice of browser automation tool is left to Claude.